"They're all finished, so they can't be using up room," assumes the developer of a tabletop campaign generator, whose lead agent has spun up two dozen helpers for towns, monsters and side quests in a single session.

In Claude Managed Agents (beta), finished helpers do use up room. Each subagent of a multiagent session runs in a child thread, and a session can have at most 25 child threads. Idle threads count toward the 25 until they are archived. Archiving one in the Python SDK looks like this:

```python
client.beta.sessions.threads.archive(thread_id, session_id=session_id)
```

Two kinds of thread are exempt from the cap: advisor threads, used when an agent consults an advisor mid-turn, and the threads of a dynamic workflow run. For a campaign with hundreds of pieces, a workflow run suits the work better than a roster of helpers, and it has its own server-set limits.